**What should I persist at login so I can still tell verified emails apart later, given that Claude's refreshed ID tokens drop the verification flag?**

Save two things at every sign-in to your app: the email address, and whether the ID token included `email_verified`. After each refresh, compare addresses. An unchanged address is treated as it was at sign-in, and a different address is treated as unverified. In Python, with claims from ID tokens that you've already validated:

```python
# At each sign-in
stored_email = signin_claims.get("email")
stored_verified = "email_verified" in signin_claims

# After a refresh whose scopes include email
if refresh_claims["email"] == stored_email:
    verified = stored_verified
else:
    verified = False
```

The presence check works because `email_verified` is either `true` or absent, never `false`. Both claims need the `email` scope. Signing in with Claude is a Beta Service, so these details can change.